**Q: My MCP server needs a language model for one of its tools. I assume the server has to make that call itself and eat the cost, right?**

Not necessarily. The Model Context Protocol (MCP) has a feature for this situation called sampling. With sampling, your MCP server requests the language model call through the client that is connected to it, instead of making the call on its own. The result is that both the AI costs and the complexity shift from the server to the client. Keep in mind that configuration flags in MCP affect functionality, particularly server-initiated requests. Claude Academy's course "Model Context Protocol: Advanced topics" teaches sampling in its "Core MCP features" section, with an interactive walkthrough of the flow.